A high school teacher whose students are behind on energy transfer wonders how far back to reach for a bridge, perhaps through years of earlier content. Rule R3 in the science reference of Anthropic's `k12-lesson-differentiation` skill gives Claude a method for finding the conceptual prerequisite.

It begins with the DCI (disciplinary core idea) code from the lesson's Performance Expectation. NGSS DCI progressions are explicit: the same core idea appears at K–2, 3–5, 6–8 and 9–12 at increasing sophistication. Claude identifies the conceptual model that students in the prior grade band built for that DCI, uses it as the below-level scaffold's bridge, and names it as the prerequisite in the Three-Dimensional Map.

This is typically a within- or adjacent-grade-band dependency, not a cascading cross-grade chain. Students apply the earlier model to explain the new phenomenon; they do not get an easier investigation.